**Do existing spend limits cover Office add-ins and design work?**

Spend limits that a Claude Enterprise admin has set for the organization, for groups, or for individual users carry over to work done in Excel, PowerPoint, Word, and Outlook, and so do model restrictions. Those add-ins make up Claude for M365. Design work is charged against the organization's consumption at standard API rates and stays within the same three levels of limits; the product involved is Claude Design, currently in beta.